Attributing access records is the platform's job when customers get Enterprise Frontier Safeguards (EFS) through it, because Access Transparency records aren't delivered directly to those customers. Three outcomes are possible for each record. It may carry `user_profile_id`, which points to the customer. It may lack that field but carry a message ID in `resource_details.id`, which the platform looks up in its log. Or both may be absent, in which case no customer is named. The place to find these records is the platform's Compliance API Activity Feed.